**Q: I'm building a tool where someone loads a big document and then fires off a string of questions about it. Each call to Claude includes the whole thing. Is there a feature suited to this?**

Use prompt caching in the Claude API. Document analysis, where you ask multiple questions about the same large document, is one of the scenarios it works best for. On the first request, Claude preprocesses the document (tokenizing, creating embeddings, adding context) and writes the results to a cache. Subsequent questions read that saved work, so they run more quickly and you pay less for the cached portion. Keep timing in mind: cached content lives for 5 minutes by default, with each reuse refreshing the timer at no extra cost.